# Timeline: An HTTP Tool Call Through an MCP TypeScript SDK v2 Server

This sequence follows the design in the mcp-builder skill's Node/TypeScript guide for v2 of the MCP TypeScript SDK, in which a factory function, `createServer()`, builds the `McpServer`.

**Process start.** Module-scope code runs once. This is where the guide places API clients, connection pools, caches and configuration. The factory closes over these objects, which keeps each run of it cheap. In the guide's complete example, one file supports both transports and the `TRANSPORT` environment variable decides which is used.

**A request arrives.** `createMcpHandler(createServer)` calls the factory for this request, as it does for every HTTP request. Under stdio the timing differs: `serveStdio(createServer)` makes one call for the connection.

**The instance is built.** Behind `createMcpHandler`, the factory receives the request context. A server written as `createMcpHandler(({ authInfo }) => ...)` can use it to construct an instance for one authenticated caller.

**The tool handler calls upstream.** The handler passes `ctx.mcpReq.signal` to the API helper, which combines it with a timeout in the options it gives `fetch`:

```typescript
signal: AbortSignal.any([signal, AbortSignal.timeout(30_000)])
```

**The client cancels, or 30 seconds pass.** Either event aborts the `fetch`. A cancelled tool call thus takes its upstream request with it.

**The next request arrives.** The factory runs again and a new instance serves it. Since the HTTP server keeps no state between requests, it scales horizontally as-is.